**`Model.builder()` won't compile. And what do I pass if the model I want has no constant? (Anthropic Java SDK)**

`Model` is an enum-like class, and enum-like classes in the Anthropic Java SDK have no builder and no `toBuilder()` method. Pick one of the constants when it exists:

```java
MessageCreateParams params = MessageCreateParams.builder()
    .maxTokens(1024L)
    .addUserMessage("Name three rivers in Spain")
    .model(Model.CLAUDE_OPUS_5_6)
    .build();
```

When a value has no constant, call the class's `of()` method instead.

Union classes, which hold one of several possible variants, also lack both a builder and `toBuilder()`. You create a union through one of its static methods. `ContentBlockParam.ofText()` is an example. Most other request and response classes, including `MessageCreateParams`, do have a builder.